Three requests land on a university media technician's desk in one week. A lecturer uploads a single clip and wants its text right away. The library has years of talks sitting in Amazon S3 storage and is in no hurry. The communications office has exported videos and wants to search what was said in them.

All three fit Zoom AI Services Scribe, according to the Scribe Transcription Pipeline use case in the partner-built Zoom plugin for Claude (GitHub repository anthropics/knowledge-work-plugins). It lists exactly these jobs for the `scribe` skill: one uploaded file that should be transcribed immediately, S3 archive transcription in the background, and post-processing exported media files into searchable transcript data. What they share is that the input is already a file or storage object, which is the condition the use case sets for choosing Scribe.